# Skills that can't read their own files in Code sessions

Skills that read their own files stop working in Code, the embedded Claude Code interface of Claude Desktop on third-party (3P), when a session loses read access to its plugin and attachment folders. That loss can come from merged policies. It occurs where Claude Desktop limits reads with `blockReadsOutsideWorkingDirectories`, `parentSettingsBehavior` is `"merge"` so that both policies apply, and the Claude Code policy uses `allowManagedPermissionRulesOnly`. Administrators who depend on the read block should keep `allowManagedPermissionRulesOnly` out of the Claude Code policy they deploy.